Halfway through a long agent run, Diego, a developer at a furniture retailer, needs to give the agent one more tool without losing the four that it already has. Sending only the new one would be a mistake.

In the beta Managed Agents Sessions API on the Claude platform, a mid-session agent configuration update is described by `BetaManagedAgentsSessionAgentUpdate`. Only `tools` and `mcp_servers` are updatable. The update is a full replacement: the provided array becomes the new value. An array holding just Diego's new tool would therefore leave the agent with one tool.

To preserve existing entries, he gets the session, modifies the array, and posts it back:

```
GET  /v1/sessions/{session_id}
POST /v1/sessions/{session_id}
```

Between the two calls, he adds the fifth tool to the `tools` array. The same procedure applies to `mcp_servers`.